**Q: We wrote a custom Skill and also use the built-in Word and PDF ones. Do these need installing or a different request field on Claude Platform on AWS?**

The request field doesn't change. Agent Skills on Claude Platform on AWS are specified with `container.skills`, the parameter you already use on the Claude API, and it serves pre-built and custom Skills alike.

The built-in ones need nothing installed. All of the pre-built Skills work on the platform without extra setup, and that covers PowerPoint, Excel, Word and PDF.

This parity comes from Claude Platform on AWS using the Claude API endpoints directly. The parts of the request that differ are the base URL, the authentication method and the `anthropic-workspace-id` header, which identifies the workspace the request targets.